**Questions and Answers: Google LLC's BigQuery Plugin in the Claude Marketplace**

*Does the Claude plugin marketplace list a plugin for working with BigQuery?*
Yes. The marketplace on claude.com includes a plugin named BigQuery Data Analytics, whose description refers to BigQuery datasets and data.

*Who makes it?*
Google LLC does. The plugin appears in Claude's marketplace, and its listing credits Google LLC under "Made by."

*What is it meant to do?*
According to its listing, BigQuery Data Analytics has three uses: connecting to BigQuery datasets and data, querying them, and generating data insights for them. The exact wording is "Connect, query, and generate data insights for BigQuery datasets and data."

*Is it only for running queries?*
Querying is one of the three uses in the description. The listing places it between connecting, which it names first, and generating data insights, which it names last.

*Where is the listing?*
The address is claude.com/marketplace/plugins/bigquery-data-analytics. The last part of that address is the plugin's name in lowercase, with hyphens in place of spaces.

*How many installs does the listing report?*
The page showed 553 installs when it was recorded.

*What else appears on the page?*
A "Plugin source" field offers a link labeled "View source," alongside the maker's name, the install count and the one-sentence description.